# A token set on the thread during retries

A token set on an Anthropic Go SDK message thread (beta) needs handling when you retry after an automatic resume fails or you leave its stream. To repeat a `Send` that had messages, set the token on the thread again. If you replace the history instead, clear the token. Such a retry starts the call over, so output is billed again.